**`<available_skills>`: an XML Agent Skills catalog**

`<available_skills>` is the outer element in an example XML catalog, the list that tells a model which Agent Skills an agent has discovered. Inside it, each skill gets one `<skill>` element holding `<name>`, `<description>` and `<location>`, the last being the path to the skill's `SKILL.md` file. XML is one option for the catalog; JSON or a bulleted list also works.

```xml
<available_skills>
  <skill>
    <name>pdf-processing</name>
    <description>Extract PDF text, fill forms, merge files. Use when handling PDFs.</description>
    <location>/home/user/.agents/skills/pdf-processing/SKILL.md</location>
  </skill>
</available_skills>
```